**Finding the error code behind a 403**

After an HTTP 403 from `DELETE /v1/organizations/service_accounts/{service_account_id}/workspaces/{workspace_id}`, the field to inspect in the response body is `error.details.error_code`. Its value can be `sandbox_egress_restricted`, a code that comes with status 403. That code exists alongside the general HTTP errors that every Claude API method may produce. The endpoint, part of the beta organization API, is named Remove Workspace From Service Account.